Quiz hosts using a pub-trivia generator flagged one round of questions as garbled. The developer drafts a report to Anthropic and can describe the call only as "around nine on Tuesday," because the Java backend stored nothing that identifies it.

Each report should include the request's ID, which the Claude API sends in the `request-id` response header. The Anthropic Java SDK exposes it through a raw response. Inserting `withRawResponse()` before `create` yields an `HttpResponseFor<Message>`, and its `requestId()` method reads the header:

```java
import com.anthropic.core.http.HttpResponseFor;
import com.anthropic.models.messages.Message;
import java.util.Optional;

HttpResponseFor<Message> message = client.messages().withRawResponse().create(params);

Optional<String> requestId = message.requestId();
```

The return type is `Optional<String>`, so the code must unwrap it before saving. Once the trivia backend stores that value beside each generated round, the next complaint can be matched to an ID that goes into the report.